Tab and newline are the only raw control characters that Claude Code 2.1.290 tolerates in one kind of shell command; any other one causes a refusal, and the accompanying message points out where the characters sit. The rule applies to `!` shell commands, and it was introduced for both skills and custom commands in that release of Anthropic's coding tool.